The advisor tool in the Claude API has a `model` setting that names the advisor model, while the executor is the model running the request. With a Claude Sonnet 5.5 executor, five values of that setting return HTTP 400: Claude Opus 4.8, Claude Opus 4.7, Claude Opus 4.6, Claude Sonnet 5 and Sonnet 4.6. None of them can serve as advisor to Claude Sonnet 5.5.